The Clear Street Studio connector for Claude includes, alongside its account, entity and margin tools, eleven more tools. Their names refer to positions, orders, digital assets, event contracts, inventory, locate orders and elections, and each has the `studio-public-api.` prefix:

```
studio-public-api.get_position
studio-public-api.get_order
studio-public-api.get_digital_asset_order
studio-public-api.get_digital_asset_trade
studio-public-api.get_event_contract_order
studio-public-api.get_event_contract_trade
studio-public-api.get_event_contract_cash_balance
studio-public-api.get_inventory
studio-public-api.get_locate_order
studio-public-api.get_election
studio-public-api.get_election_withdrawal
```